`db-reader` is an example Claude Code subagent that validates database queries before they run. A subagent is a specialized assistant working in its own context window, and this one is given Bash as its only tool. A hook attached to it blocks any command that contains a common SQL write keyword. That check is partial: writes that avoid those keywords pass through the hook. For that reason `db-reader` should connect to the database as a read-only user.